**How do I look up a single credential in a Managed Agents vault, and what comes back?**

Call GetCredential, which returns the credential's metadata. In Claude Managed Agents (beta), a credential is an individual secret stored inside a vault, so the request names both the vault and the credential:

```
GET /v1/vaults/{vault_id}/credentials/{credential_id}
```

With the Python or TypeScript SDK, the method is `client.beta.vaults.credentials.retrieve`. Over raw HTTP, add the header `anthropic-beta: managed-agents-2026-04-01`. Leaving off the final `{credential_id}` segment gives you a different operation, ListCredentials, which lists the credentials in the vault. To see details about the vault itself, use `GET /v1/vaults/{vault_id}`.